Is every guardrail, tool, and instruction in an application still necessary after a model upgrade? The question is worth asking on a move to Claude Fable 5, because the model is generally more capable than its predecessors on almost all tasks. Deciding what is still needed is not the only review to make. Several behavioral differences separate Claude Fable 5 from Claude Opus 4.8, so prompts or scaffolding might need updating.